`hs_next_step` is the HubSpot field that holds the next step, and during CRM cleanup the `crm-autopilot` skill in Anthropic's small-business plugin tells Claude not to overwrite an owner-set value just because a recent email suggests something different. The owner's entry may reflect context the skill can't see, such as a phone call, a Slack thread or a private note. Claude is to show the current value, explicitly propose the change, whether appending or replacing, and wait for approval.